A fitness-equipment maker has one Anthropic organization on Claude Platform on AWS. Its roadmap lists two separate items for that organization: join a safeguards beta for an internal firmware-notes tool, and switch on the health-data setting. The developer asks which to do first.

Neither order works in one organization. The beta is Enterprise Frontier Safeguards (EFS), and the setting is HIPAA readiness. An organization with HIPAA readiness turned on can't get EFS. In the other direction, EFS access requires Anthropic to have a record that the organization doesn't process protected health information (PHI), and that record rules out HIPAA readiness for the organization.

The two items belong in separate organizations. Workloads with PHI go in an organization with HIPAA readiness turned on, which needs a Business Associate Agreement (BAA) with Anthropic. PHI must not be sent to a workspace that uses EFS.